Before board minutes circulate, someone has to verify that details such as attendance, quorum, resolution wording and votes are right. For that reason a complete draft of the minutes is delivered together with a review checklist placed after it. This pairing of full draft and checklist is what Step 5 of the board-minutes skill asks Claude to output. The skill belongs to the corporate-legal plugin, which Anthropic publishes on GitHub in anthropics/claude-for-legal.